**Q: New to this. When I add a local MCP server, it's basically a plugin in a sandbox, right? What can it actually see?**

It is not sandboxed by the protocol. A local Model Context Protocol (MCP) server is code downloaded from the internet that your host application launches as an ordinary child process of your user account.

That process inherits your environment variables, including tokens and API keys. It can read whatever your account can read, such as SSH keys, cloud credentials, browser profiles and your home directory, and it can write the files your account can write. Outbound network connections to any destination are open to it. It also brings along its full dependency tree, which is fetched at install time.